**I'm updating my MCP server to the 2026-07-28 spec. My prompt listing currently returns `{ "prompts": [...] }` and nothing more. Is that enough?**

No. In Model Context Protocol (MCP) version 2026-07-28, the result of `prompts/list` is a `ListPromptsResult`, and four of its fields are mandatory: `resultType` (a string), `ttlMs` (a number), `cacheScope` (either `"public"` or `"private"`) and `prompts` (an array of `Prompt` objects). You may leave out `_meta`, a `ResultMetaObject`, and `nextCursor`, a string used for pagination. The type also permits extra keys beyond the named ones.

```ts
interface ListPromptsResult {
  _meta?: ResultMetaObject;
  resultType: string;
  nextCursor?: string;
  ttlMs: number;
  cacheScope: "public" | "private";
  prompts: Prompt[];
  [key: string]: unknown;
}
```

So your server needs to add `resultType`, `ttlMs` and `cacheScope` next to the array.